# Flashcards: async tools and Message Batch tracing on the Claude API

These cards cover async tools on the Messages API (launched December 9, 2026) and the tracing spans for Message Batches (reported December 10, 2026).

**Card 1.** *What does an application send first when a tool call will be slow?*
A `tool_result` block whose `status` is `"running"`, sent right away. The tool's result follows when it is ready.

**Card 2.** *What happens between those two messages?*
Claude keeps working.

**Card 3.** *What is the wait tool, and where does it go?*
It is a new tool that the application declares in `tools`. Claude calls it when nothing is left to do or say until a result arrives.

**Card 4.** *Can every model on every platform use async tools?*
Support at launch varied by platform and model. On the Claude API, code could look up the model's `capabilities.async_tools.supported` value in the Models API.

**Card 5.** *The SDK has no types for async tools. What is the fix?*
Update to the latest SDK version.

**Card 6.** *Which span covers a request inside a Message Batch, and when is it emitted?*
The span is `anthropic.messages.create`, emitted when the API processes the request. Large batches can produce many of them.

**Card 7.** *When do those spans hold prompts and replies?*
They do so with Full content, the telemetry destination setting that includes request content.

**Card 8.** *How is one batch excluded from these spans?*
Its create request is sent with a `traceparent` header that has the sampled flag off.